A security reviewer looking over a mobile fitness app asks what can be added to the link that sends people to Zoom for consent. The zoom-oauth skill in the partner-built Zoom plugin (anthropics/knowledge-work-plugins) lists three optional parameters for the request to `https://zoom.us/oauth/authorize` in the authorization code flow.

The `state` parameter provides CSRF (cross-site request forgery) protection and maintains state through the flow. The `code_challenge` parameter is for PKCE, or Proof Key for Code Exchange, which the skill recommends for public clients such as mobile apps that cannot keep secrets. The `code_challenge_method` parameter accepts `S256` or `plain`.

One default deserves the reviewer's attention. `code_challenge_method` defaults to plain, so a team that wants `S256` has to set it explicitly in the authorize request.